**Previewing the kit's output before spending anything**

Anyone who wants to know what Anthropic's single-agent-loop-kit produces, before spending anything on a run, can look at a recorded run of its runbook on the fictional Tamberwick Home support desk. One caution applies: the recorded plan reveals the verdict reached for each subagent, so reading it early spoils the exercise. Do the audit first and open the records afterwards. The run, which covers a baseline and the first fold, is stored in `examples/support-desk/example-run/` of the repository `anthropics/single-agent-loop-kit`.